**Q: With Claude's Inference hooks turned on, what happens between a user pressing enter in Claude Code and the model starting to answer?**

If the prompt is a governed one, it is held. Claude sends a signed request to your organization's AI security server and waits for its verdict, which is allow or deny, before inference proceeds. Every denial is recorded in the compliance Activity Feed. What happens on a failure is configurable, so decide on that handling when you set up the hook.

The same flow applies to governed prompts in claude.ai and Cowork. Inference hooks were released on August 5, 2026, in beta for Claude Enterprise organizations.